A verification loop in Claude Code, the process in which Claude checks and attempts to fix its work, can be kicked off in four ways: standalone, embedded, chained, or tied to a PR. Delba de Oliveira's July 22, 2026 article advises matching the check to where it runs. A standalone check is invoked deliberately, an embedded one fires as part of the skill that produces the work, and a chained one is called by another skill at its end.